**`discovery`, `explicit_url` and `inline`: the values of `jwks.type`**

`discovery`, `explicit_url` and `inline` are the three key source modes available when you register a federation issuer for Workload Identity Federation on Claude Platform. Each tells Anthropic how to obtain the issuer's JWKS, the public keys that verify JWT signatures. `discovery`, the default, reads a public OIDC discovery document. `explicit_url` fetches a publicly reachable JWKS directly. `inline` uses keys you supply, with no outbound request from Anthropic. Every type has its own companion fields (`discovery_base`, `url`, `keys`), and these are mutually exclusive.